A payables clerk has just received a wallet address from a new supplier. No payment has been made yet, and he would like the supplier's name in place before the first one goes out.

He does not need to wait for activity. According to the tres-import-contacts skill in the TRES Finance plugin for Claude Code, the TRES mutations `setCustomAccountName` and `setCustomAccountNameLabelTags` work even for addresses that TRES has never seen in a transaction. They create the address book entry regardless. The first mutation sets the contact name and the second sets its tags.

To add the supplier, he puts a row in a CSV or XLSX file with the Contact Name and Contact Address columns filled in, plus an optional Contact Tag such as "Vendor". The skill imports that row like any other validated row.